# Monitoring guide: expected signals versus real faults after a fallback

Dashboards for services that use server-side fallback (Claude API beta; headers `server-side-fallback-2026-07-01` or `server-side-fallback-2026-06-01`) show patterns that look like bugs. The feature reruns a request on another model after a safety classifier refuses. Sort the signals as follows.

**Expected, so don't alert**

- *A stream's output exceeds `max_tokens`.* The limit applies to each attempt separately, so the total can be higher.
- *Thinking text vanishes.* When Claude Sonnet 5.5 with `between_tools` thinking falls back to Claude Sonnet 5, the attempt uses `thinking: {"type": "disabled"}` and returns none.
- *A message thread lacks a turn.* Turns written by a fallback model aren't stored. In threads the API might also skip a fallback model.
- *Text restarts.* With Resumable Messages, the fallback model begins the interrupted text again.
- *A resumed request never fell back.* None runs when the resume follows `max_tokens` or the server timeout.
- *A declined summary stayed declined.* Compaction and context editing carry over, but that summary doesn't fall back.
- *A refusal has token fields.* Both headers are also fallback credit betas, so a refusal can return a fallback credit token.
- *The fallback model called a tool.* Server tools, the MCP connector, and the advisor tool remain available to it.
- *The tier never varies.* All attempts use the request's `service_tier`.

**Fix in code**

- *A request holds both a fallback credit token and `fallbacks`.* The two aren't accepted together, so send the token without `fallbacks`.
- *Only some requests of a thread carry `fallbacks`.* Send it on all of them or on none.
- *Tool runner streams fail after a fallback.* This is a known limit, and the tool runner works with `fallbacks` when it doesn't stream.